`code_execution_20250825` is one of the versioned `type` strings that switch on the code execution tool in a Claude Messages API request. It goes in an entry of the `tools` array, paired with the name `code_execution`, and it covers Bash commands and file operations in a sandboxed container. No `anthropic-beta` header is required. This Python SDK call enables it for `claude-opus-5-6`:

```python
import anthropic

client = anthropic.Anthropic()

response = client.messages.create(
    model="claude-opus-5-6",
    max_tokens=4096,
    messages=[{"role": "user", "content": "Compute the variance of [4, 8, 15, 16, 23, 42]"}],
    tools=[{"type": "code_execution_20250825", "name": "code_execution"}],
)
print(response.to_json())
```